Stream processing on a backend for Zoom Realtime Media Streams (RTMS) does not begin until a webhook arrives. The trigger is an RTMS start event: `meeting.rtms_started`, `webinar.rtms_started` or `session.rtms_started`. Until one is received, the backend waits. The Zoom plugin's `zoom-rtms` skill in anthropics/knowledge-work-plugins labels this order the "Kickoff model", and its manual WebSocket example shows it, with `RTMS_EVENTS` holding the three event names and `connectToRTMS` opening the signaling WebSocket.

```javascript
app.post('/webhook', (req, res) => {
  res.status(200).send();  // CRITICAL: Respond immediately!

  const { event, payload } = req.body;
  if (RTMS_EVENTS.includes(event)) {
    connectToRTMS(payload);
  }
});
```